**Q: One of my regulars always pays by check. Am I right that the invoice-chase skill's PayPal check won't notice his payment?**

A: Yes, that's correct. In Anthropic's small-business plugin, the invoice-chase skill cross-references overdue customers against PayPal, and that step only catches PayPal payments. A customer who paid by check or by ACH bank transfer may still appear as overdue in accounts receivable. The skill handles the gap by telling Claude to put this note in the summary: "PayPal history only — check/ACH payments not verified." It also says to let the owner confirm before sending, so you have the chance to point out that the check arrived before a reminder goes to that customer.